**`error.details.error_code` in SDK errors**

`error.details.error_code` is the field to look for when the Admin API refuses a customer-owned storage request for Enterprise Frontier Safeguards (beta). In the Python, TypeScript, C#, Go, Java, PHP and Ruby SDKs, the failed call produces an error whose text contains the whole response body, and the field appears there. The Rust SDK differs: its error text omits the body, so call `error_code()` on the API error.